**Q: I'd like connector logins that start in Claude Desktop to complete in the browser instead of inside the app. Possible? My policy template shows nothing for it.**

Set `disableConnectorSignInInApp` to true, adding the key by hand if your template doesn't list it. This Boolean system policy for Team and Enterprise plans defaults to false and requires Claude Desktop 2.26454.0 or later. When true, a connector sign-in started in Claude Desktop finishes in the browser. When false, Claude Desktop can finish it in the app. A misspelled value counts as true.

The key doesn't cover a sign-in that a local Code session or Cowork task runs for its own MCP server. After changing the value, quit and reopen Claude Desktop. Put every key you use in the same MDM profile.